**The agent reports a saved memory that isn't in the store**

An agent's `write` call completes, yet the memory later holds different text. In self-hosted sandboxes for Claude Managed Agents (beta), `write` and `edit` alter only the local copy. If the same memory also changed in a store attached with `access: "read_write"` before the next sync, the store's version replaces the agent's, and a local deletion is discarded in the same way. No message reaches the agent about either loss. The evidence exists in one place: a warning in the worker's log.